**Three beginner questions in one place**

A retired postal worker named Glenn sends his first messages to an AI and notices a short pause in which it seems to be pondering. He wonders what that pause is, whether the replies are reliable, and what the tool learns about him.

All three questions are covered by "Learning the basics," the opening part of Claude Academy's "How AI works" collection. It holds three items. "What happens when you talk to AI?" is a video that walks through what is going on under the hood in the moment when an AI appears to be "thinking." "Can you trust what AI tells you?" takes up reliability. "What does AI know about me?" deals with the details a person shares. Glenn can watch the video first, since it matches the pause he noticed, and then open the other two.